**Cloud threads in a Claude Code project and repository hooks**

A cloud thread in a Claude Code project skips the hooks that a repository defines in `.claude/settings.json`. A SessionStart hook committed there to install packages therefore has no effect on the thread. The replacement depends on where the thread runs. An Anthropic-hosted environment calls for a setup script, the script that provisions the VM before Claude Code launches. A self-hosted environment, which runs cloud sessions on an organization's own infrastructure, calls for a hook in the runner host's settings.